Sublabels need their own entries in a label rule for Claude Enterprise Inference hooks. In the beta file checks, the AI security server blocks an upload by comparing each `label_id` in the file frame with a list of Microsoft Purview label GUIDs. A file names only the label that was applied to it, so a file given a sublabel matches only if that sublabel's GUID is on the list. Microsoft's guide [Create and configure sensitivity labels and their policies](https://learn.microsoft.com/purview/create-sensitivity-labels) shows how to list them.